**Smallest valid layout for skill files in Terraform?**

The Anthropic Terraform provider's `anthropic_skill` resource publishes a folder of files as a skill, with one `file` block per file:

```hcl
file {
  path   = "my-skill/SKILL.md"
  source = "skills/my-skill/SKILL.md"
}

file {
  path    = "my-skill/notes.txt"
  content = "Reply in short sentences."
}
```

`path` is the file's location in the skill. Each block adds exactly one of `source`, a file on disk (binary files work), or `content`, text written in the configuration. Every `path` starts with the same top-level folder, and `SKILL.md` sits directly inside it. The folder's name must match the `name` in the `SKILL.md` frontmatter, so here that `name` is `my-skill`.